One false alarm in an exceptions list is what makes a supervisor stop reading the rest of it. For that reason, a machine with no downtime, a supplier with no purchase orders in the window, or an item-master part with neither plan nor production is kept out of the exceptions and out of every exception count, provided it is genuinely one-sided. The `daily-production-report` skill in Anthropic's Claude for Manufacturing plugin lists these under "Checked, nothing wrong". They belong to Class 6 ("report, do not alarm") of the mismatch classes defined for `data-consolidate`.